**Federation issuers in the Claude API**

Workload identity federation rests on a record of which outside identity providers an organization trusts. In the Claude API that record is the federation issuer. An administrator creates one with `POST /v1/organizations/federation_issuers`, and the response is a `FederationIssuer` object marked `type: "federation_issuer"`. The object stands for an external OIDC provider whose JWTs can be used in the jwt-bearer grant defined by RFC 7523.

The link between a JWT and its issuer record is the `iss` claim. The record's `issuer_url` stores the expected value, and an incoming token must carry exactly that string. Whether the URL is also a network address that Anthropic contacts depends on how signing keys are obtained, which the `jwks` field sets. With `jwks.type` of `discovery` and no `discovery_base`, Anthropic retrieves the discovery document from the issuer URL, so that URL has to be public and served over HTTPS. Under `explicit_url` or `inline`, the URL serves only as the value to match and is never fetched.

Replay protection is configured per issuer. The boolean `check_jti` is true unless set otherwise, and it makes the exchange enforce single use of a token's `jti` (JWT ID) claim. The protection has a limit: an assertion that contains no `jti` is still accepted, and no single-use rule applies to it.

Each issuer also carries its own history. The timestamps `created_at` and `updated_at` show when it was created and last changed. The actor that created, last updated or archived it appears in `created_by_actor_id`, `updated_by_actor_id` or `archived_by_actor_id` as a tagged ID prefixed `user_` or `svac_`, and any of the three can be null.